Lucía, a data engineer, set Claude Code to save a copy of her chat to a file just before the conversation gets condensed. Later she wants Claude to consult that copy, and it doesn't know which file holds it.

Her backup is a hook on the PreCompact event, and this is expected. Most Claude Code hooks don't have their output saved to the main context window unless the configuration explicitly returns it, so Claude wouldn't know where the chat history was written. For Claude to see that information, the hook's configuration has to return it explicitly. Some hook output does reach the main window: when a blocking hook denies a call, its standard error is saved in context so that Claude knows why the call was denied.